"Map Security posture events to OCSF" is the Anthropic guide that documents how Security posture events from the Compliance API map to the Open Cybersecurity Schema Framework (OCSF). The events in question are Activity Feed activities with the `type` `org_security_control_attestation_updated` and fields such as `control`, `action`, `status`, `actor` and `created_at`. The guide is a next step after a scheduled read of `GET /v1/compliance/activities` is delivering those activities to a security information and event management (SIEM) system.